# Design note: what the VS Code panel keeps from Claude Code mods

A Claude Code mod is a plugin that can add to the interface or redraw parts of it. The chat panel of the Claude Code VS Code extension reserves several parts for itself and marks what a mod contributes.

**Attribution.** Anything a mod draws or rewrites is framed and labeled with the name of its plugin. For a plugin named token-chart, the label reads, for example, **From the token-chart plugin** or **Edited by the token-chart plugin**.

**The question card.** `AskUserQuestion` is the render site, or drawable place, for the dialog Claude opens to ask the user a question. The panel keeps its own question card there and puts the mod's elements above it. Changed props passed to `next` have no effect on the card. A hook adds to the dialog by returning a tree that holds Claude Code's drawing exactly once, below the mod's elements:

```javascript
on('ui.render', { component: 'AskUserQuestion' }, async ($, e, next) => {
  const { Box, Text } = $.ui.resolve(e)
  const theirs = await next(e)
  return Box({ flexDirection: 'column', children: [Text({ children: ['A note above the card'] }), theirs] })
})
```

**Suggestion text.** The dim text in the prompt box belongs to Claude's own suggestions. A mod's `$.prompt.suggest` call therefore shows nothing in the panel and resolves with `isShown: false`.

**The stack above the prompt box.** Toasts and status lines share one stack directly above the prompt box, and panes join it when the panel is narrow. Each mod gets one status line. While a dialog or a permission request is showing, the whole stack is hidden. Text is capped as well: 200 characters or two rows for a status line, and 500 characters for a toast.